Farah operates the service through which Claude reaches her team's support tools. To learn which calls were allowed and which were refused, she turned on a setting that writes every request header to the log.

That setting captures too much. With Claude Tag's Federated agent access, a gateway receives Claude's identity token, a signed JWT, in the `Authorization: Bearer` header. A verifier should log the token's subject and its own decision, and never the token itself.

The subject is the `sub` claim, which names both the organization and the agent, for example `wimse://identity.anthropic.com/org/org_01Hx7rQkPzT9sN3mVbJw2eYd/agent/cagt_01Mz4kVnXr8TqWb2pLsJ7hYe` (made-up IDs). Paired with accept or reject, it answers Farah's question. Before pinning a subject learned from logs, she should check that it starts with her **Subject prefix**. Such a subject can also belong to an agent that several channels share, and a rule pinned to it accepts tokens from those channels too.